Fewer than about four options is the range where one common rescaling method becomes misleading in a trade study. With so few candidate designs, even the smallest gap on a criterion is stretched into a score of 0 against a score of 1, and the ranking can reverse although the underlying data hasn't changed. The method is min-max normalization, and the instruction not to use it below that rough threshold comes from trade-study-report, a skill in Anthropic's Claude for Manufacturing plugin.